**Why a public repository can't be picked for Claude Tag skills**

An admin whose plugins sit in a public GitHub repository can't choose it during marketplace registration for Claude Tag, because only private or internal repositories qualify. Forking the public repository into a private one solves this. Structure matters as well as visibility: there is one folder per plugin (a package of one or more skills), and a root-level `.claude-plugin/marketplace.json` names them all. That structure is the Claude Code plugin marketplace layout, which a Claude Tag skills repository follows.